Holding a token from the secrets manager, a developer at a marina-management company is unsure whether to pass it as an environment variable to the container that connects the berth-reservation server to claude.ai.

In the Docker Compose stack for an MCP tunnel in Claude Enterprise, that container is `tunnel-client`, and the connect token reaches it as a read-only file. The file `./data/connect-token` appears inside at `/etc/tunnel-client/connect-token`. The environment variable in the reference file is `TUNNEL_ID`. This excerpt shows the relevant keys:

```yaml
tunnel-client:
  image: ${TUNNEL_CLIENT_IMAGE:?}
  command: ["connect", "--config=/etc/tunnel-client/config.yaml"]
  environment:
    TUNNEL_ID: ${TUNNEL_ID:?}
  volumes:
    - {type: bind, source: ./config/tunnel-client.yaml, target: /etc/tunnel-client/config.yaml, read_only: true, bind: {create_host_path: false}}
    - {type: bind, source: ./data/connect-token, target: /etc/tunnel-client/connect-token, read_only: true, bind: {create_host_path: false}}
```

The client's config, `./config/tunnel-client.yaml`, is mounted read-only as well. The token needs careful handling, because any tunnel client that connects with it can receive any request for the tunnel.